A parent educating two children at home in England plans by phase and subject rather than lesson by lesson. He asks whether Claude, once linked to a free curriculum library, has ways in that are organised at that broader level.

The Oak National Academy connector for Claude covers Key Stages 1 to 4, the phases across which Oak's content is planned. Its Claude marketplace listing names five key stage tools, meaning functions offered to Claude:

```
get-key-stages
get-key-stages-subject-assets
get-key-stages-subject-lessons
get-key-stages-subject-questions
get-key-stages-subject-units
```

It also names four programme tools:

```
get-programmes
get-programmes-assets
get-programmes-questions
get-programmes-units
```

Both families have assets, questions and units variants, while only the key stage family includes a lessons variant. He adds the connector with "Add to Claude" and, as the listing advises, checks carefully that anything created suits his children.